One travel blog gives one writer's take on how much to tip, how to behave in restaurants, how transit runs and which mistakes tourists tend to make. A traveler who wants the full picture of local customs ahead of a trip needs findings pulled from several places and gathered into one complete report. Claude's Research feature does that job by searching across multiple sources.